**Sending a label alongside the marketplace archive**

*I'd like to tag each validation run with a build number as a second form field. The zip is around 40 MB. Will the Claude Enterprise Plugins API take that?*

Both parts of that plan fail. `POST /v1/organizations/plugin_marketplaces/validate_archive` answers `400` if any form field besides `archive` is present. It does the same if the body isn't `multipart/form-data`, or if `archive` is missing, appears more than once, or isn't a file part with a file name. Size is a separate failure: an `archive` part or a declared body length above 32 MB returns `413`. Trim the archive, or validate by URL with `validate_repository` if it's a public GitHub repository. A correct Python call sends only the file:

```python
client = anthropic.Anthropic()

with open("marketplace.zip", "rb") as archive:
    report = client.organization.plugin_marketplaces.validate_archive(archive=archive)
```